The ux-copy skill of Anthropic's Design plugin adds steps when certain connectors are available. If a knowledge base is connected, it tells Claude to pull the team's brand voice guidelines and content style guide and to check for existing copy patterns and terminology standards. If a design tool is connected, it tells Claude to view the screen context in Figma to understand the full user flow, and to check character limits and layout constraints from the design.